**As the Google Cloud admin, what's the narrowest IAM access I can give our safety team on the Claude EFS bucket?**

For Enterprise Frontier Safeguards (EFS, in beta) with a Cloud Storage bucket, two grants cover it, both inside the folder named after your Anthropic organization ID.

To review Safety Cases, the team must list and read files under `transcripts/`, `review-cases/`, `review-summaries/`, `review-notices/`, and `review-responses/`. Keep read access limited to those five folders.

To respond to a case, the team must also create files under `review-responses/`. Restrict create access to that folder alone.

You have to add both grants yourself in Google Cloud IAM. The setup file that you get from the Claude Console doesn't give your own people this access.